Nkechi has three things on her list this month: a review activity for the students she tutors, something playful for her brother's fortieth, and more practice with the Portuguese she studies in the evenings. She wonders whether one tool could make a paper puzzle for all three.

Pagespool's listing for Crossword Puzzle Maker, its plugin in the Claude marketplace, says that it "works for lessons, birthdays and languages you learn." Those three uses match her list. The plugin takes a topic, a list of words or a person as the subject of a crossword, so Nkechi can ask Claude for one on the lesson's topic, one about her brother, and one from her Portuguese word list. Each request gives her a sheet to print with the grid, the clues and, on the last page, the answers.